# Deciding whether to add Mermaid Chart to Claude

Three questions help when weighing Mermaid Chart, a plugin in the Claude marketplace.

**Do you trust the developer?**

This question comes first, because the Mermaid Chart listing tells users to use plugins only from developers they trust. It gives the reasons: Anthropic has no control over which tools developers make available, it cannot verify that those tools will work as intended, and it cannot verify that they won't change. If you don't trust the developer, the listing's advice is not to use the plugin.

**Does the described purpose match your task?**

According to its listing, Mermaid Chart "validates Mermaid syntax, renders diagrams as high-quality SVG, and displays them instantly in an interactive UI where users can preview, zoom, and iterate in real time." Someone who works with diagrams written in Mermaid syntax, and who wants that syntax checked and the result shown as an SVG, fits this description. So does someone who expects to revise a diagram several times and wants to preview and zoom in on it while iterating.

**Are the listed tools the ones you need?**

The plugin provides seven tools, which the listing identifies by name only. Three of the names pair a verb with "diagram": `save_diagram`, `update_diagram` and `repair_diagram`. The other four are `display_mermaid`, `list_personal_diagrams`, `get_diagram_by_url` and `sign_in`. Because Anthropic cannot verify that a developer's tools won't change, these seven tools may not stay as they are.

When the answer to all three questions is yes, the Mermaid Chart listing offers an "Add to Claude" link, which opens in a new tab.